**`@modelcontextprotocol/sdk` and `zod`**

`@modelcontextprotocol/sdk` is the MCP TypeScript SDK, and it also works from plain JavaScript. `zod` is the package the SDK uses to describe tool inputs. These two are the only dependencies of the server in Anthropic's quickstart "Build your first MCP server for Claude". The first command below installs them and the second lists what installed, with versions. The quickstart was verified with `@modelcontextprotocol/sdk@1.30.1` and `zod@4.6.5`.

```bash
npm install @modelcontextprotocol/sdk zod
npm ls --depth=0
```